**Configuration search for Claude API latency**

A configuration search explores combinations of latency settings for a Claude API workload. It is the approach to consider in two situations: when many levers (changes that can shorten the wait) compete, and when model and effort are in play. Once a search has produced a result, the contribution of each kept change is reported by removal: how the result moves when that single change is taken out and the others stay in place.